**The 'Add Test Case' button (2024)**

'Add Test Case' was the button for creating test cases for a prompt, according to an evaluation answer in the Claude Cookbook guide "Retrieval augmented generation", published July 2, 2024 and drawn from the Claude documentation of that time. A user clicked it, filled in values for the variables in the prompt, and repeated those steps for every additional case. The evaluation suite could then be re-run.